Someone on the Free plan who wants to chat with Claude from an installed application on a Mac, a Windows PC, or a Linux machine can do so, because Chat is included at all six plan levels (Free, Pro, Max, Ultra, Team, Enterprise). Delegating complex, multi-step work through Claude Cowork takes a paid subscription, meaning Pro, Max, Ultra, Team, or Enterprise. The application that provides both is Claude Desktop, which is offered for macOS and Windows and, as a beta, for Linux.